**Q: How does Claude decide whether one of my people can use a Slack tool? We're on Enterprise with custom roles.**

For members whose role is set to "Custom," Claude Enterprise evaluates connector access in four layers, in this order. First comes the role grant: each custom role sets a connector or an individual tool to "Always allow," "Always ask," or "Blocked." Second, the grants are combined across all the custom roles the member gets from their groups. Third, the result is checked against the organization-wide tool policy for that connector under Organization settings > Connectors. Fourth is the member's own setting in their personal approval menu, which can only be chosen from the options the first three layers leave open. Claude Code and Claude Cowork each add one further check on top of these.